For strict tool use (`strict: true`, which makes Claude's tool inputs follow a JSON Schema), Claude Platform applies one retention rule to schemas and another to messages. Tool schemas are cached for up to 24 hours since last use. Prompts and responses are not retained beyond the API response, unless a model's own data retention requirements apply or retention is needed to comply with law or combat misuse.